**If a long dynamic workflow in Claude Code gets interrupted partway, I lose everything and start from scratch, right?**

No. Progress is saved while the run proceeds, so an interrupted job picks up where it left off. Dynamic workflows, in which Claude orchestrates parallel subagents, are designed for parallel, long-running work that can stretch into hours and days. Anthropic also says the plan stays on track no matter how big the task gets, because the coordination takes place outside the conversation.